Before reporting a multi-agent job as finished, a Claude Managed Agents (beta) client has two things to confirm, in order. It first checks its list of workflow runs (executions of multi-agent programs that the agent wrote): each one it saw created needs an ending event, `workflow_run.status_ended`. It then waits for the session to go idle because the agent ended its turn, and ignores any idle that it brought about itself, for example by interrupting. That later signal is `session.status_idle` whose `stop_reason` is `end_turn`.